Five hundred is the ceiling on how many skills one agent can list in the Claude Managed Agents beta, and there is no need to choose between Anthropic's skills and your own. An Anthropic skill is referenced as `{"type": "anthropic", "skill_id": "xlsx"}`. A custom skill is referenced as `{"type": "custom", "skill_id": "skill_abc123", "version": "1"}`. Both forms can sit side by side in the same list, which is the `skills` array at the top level of the CreateAgent body.